After marking a restaurant reservation agent's function list for reuse, its developer wants proof that the change works and is unsure which logged number to watch.

Two fields in the `usage` block of a Claude Messages API response tell the story. Prompt caching of tool definitions is set up by adding `"cache_control": {"type": "ephemeral"}` to the last tool in the `tools` array, which caches all tools up to and including it as one prefix. On the first request, the token count of all those tool definitions shows up in `cache_creation_input_tokens`. On subsequent requests inside the cache lifetime, the same tokens are reported in `cache_read_input_tokens` instead.

A quick test is to send two booking questions back to back with identical tools and compare the two responses. The second call has to arrive within the lifetime, 5 minutes by default.